A developer whose HR helpdesk bot calls the Claude API through a company proxy hits the thinking error "The block is bound to a different conversation." The message includes this sentence:

```text
That setting requires the `thinking-binding-controls-2026-08-01` value in the `anthropic-beta` header.
```

The API adds it when the request had no beta header, which `thinking.block_binding.prefix_mismatch_behavior` needs. He adds `anthropic-beta: thinking-binding-controls-2026-08-01` in his code, retries, and sees the same sentence.

A repeated request for the header means it never reached the API. A proxy or library might have removed it, so the company proxy is worth inspecting.

He may instead see a different error ending in `block_binding: Extra inputs are not permitted`. That one has two possible meanings: the header didn't arrive, or thinking is off for the request.